A tech lead named Marcus is writing an onboarding checklist for new hires at a logistics company. Teammates keep mentioning four slash commands, and he has drafted a step telling newcomers to hunt down and install each one separately.

That step is unnecessary, because all four ship with Claude Code. They come in two kinds:

- `/color` and `/btw` are built-in commands.
- `/simplify` and `/loop` are bundled skills that ship with the Claude Code CLI.

A skill is the same kind of extension that users can build themselves by adding a `SKILL.md` file under `.claude/skills/<name>/`; the bundled ones simply arrive with the CLI. Marcus can delete the installation step and list the four commands under those two headings. He can also tell new hires to run `/help`, which shows what is actually available in their session.